Path A (action-first domain match) of the Common Room plugin's roi-attribution skill finds matched accounts with `list_objects`, objectType `Object`, using the Account's `cot_` object type id. The filter joins `stringListFilter any` on the Account's domain field, at most 50 domains per call, with a nested Opportunity group:

```json
{"type":"and","target":"Object","objectConfigId":"<opp cot>","targetAssocPaths":null,"clauses":[type/stage filters, created after window start]}
```

A second query then retrieves the opportunities themselves, created after the window start, through a nested Account group on the matched domains.